**Installing a new key on a proxy VM**

To swap the key on a Claude Code self-hosted Agent Proxy that runs on a Linux VM, you overwrite the key file that already exists, and you start the writing script before issuing the key. The sequence in your own terminal is: launch the script, issue the Agent Proxy key, paste it at the prompt, and look for `Saved`. A proxy whose previous key was already revoked, expired, or wrong needs a restart afterward. The script is `save-agent-proxy-key`, run as the `agent-proxy` account:

```bash
sudo -u agent-proxy bash /usr/local/sbin/save-agent-proxy-key
```